`entry.result` is the outcome object on each entry that `results_streaming` yields for a Message Batch in the Claude API Ruby SDK. Its `type` is one of four Symbols: `:succeeded`, `:errored`, `:canceled` or `:expired`. A `case` statement handles them. Note that `:succeeded` also covers refused and cut-off replies, so that branch should look at `stop_reason`.

```ruby
result = entry.result
case result.type
when :succeeded then puts result.message.stop_reason
when :errored   then puts result.error.error.type
else                 puts result.type # :canceled or :expired
end
```